A logistics startup's engineering lead has already won the argument that one AI agent can't cover route planning, carrier messaging and exception handling alone. Her team will build several agents, and now she needs guidance on how those agents should work together. Anthropic wrote for teams at that stage in "Multi-agent coordination patterns: Five approaches and when to use them," a Claude Platform article dated April 10, 2026. It is aimed at teams that have decided on a multi-agent system and must choose the coordination pattern that fits their problem, and it covers five patterns, their trade-offs, and when to evolve from one to another. A team still unsure whether it needs several agents belongs one step earlier: an earlier Anthropic post explored when multi-agent systems provide value and when a single agent is the better choice.